Whenever a position opens at her animal shelter, Priya digs out an old advertisement, edits the title, and makes up interview questions the night before. Her two co-interviewers judge applicants by gut feeling, and the three of them rarely agree on who should get a call back.

Claude Cowork suits this work, because Claude can build a hiring packet for an open role. The packet has three parts: the job post, an interview guide and a screening rubric, which is a set of criteria for assessing applicants. The Claude Academy tutorial "Hire and onboard a new team member with Claude" shows Claude building this packet for a development associate opening. Priya can ask Claude in Claude Cowork for the same three documents for her shelter's role, then hand the guide and rubric to her co-interviewers.